**The `type` of a Message Batch result**

`type` on a Message Batch result says what happened to one request in a group sent to the Claude API. The batch returns one result for every request, failed ones included. The four values are:

- `succeeded`: Claude replied.
- `errored`: the request hit an error.
- `expired`: the 24 hours ran out before Claude got the request.
- `canceled`: you canceled the batch before Claude got the request.

You don't pay for `errored`, `expired` or `canceled` requests. A refusal from Claude Opus 5.5 still counts as `succeeded`, so check `stop_reason` too.